**How to handle credentials after moving to Claude Code 2.1.332**

Three changes in Claude Code 2.1.332 touch keys, tokens and credential export. Two apply to the self-hosted runner and one applies to `awsCredentialExport`.

1. **Run setup and paste the key at the prompt.** On macOS and Linux, start the runner's setup with no arguments:

   ```bash
   claude self-hosted-runner setup
   ```

   In this release the command asks for the environment key in the terminal before Claude starts. The key is hidden as you paste it, so its characters do not appear on screen. The change is described for the no-argument form on those two systems.

2. **Find every rule that matches the old token prefix.** The self-hosted runner's `CLAUDE_CODE_OAUTH_TOKEN` can now carry a prefix ending in either `oat01-` or `oat02-`. Search your proxy rules and log scrubbers (the filters that remove secrets from logs) for `oat01-` and update each match, because a rule written for that string alone will miss a token of the newer form.

3. **Mask the entire token.** The changelog's advice for `CLAUDE_CODE_OAUTH_TOKEN` is to "mask the whole value".

4. **Allow for the new time limit on AWS credential export.** Before 2.1.332, `awsCredentialExport` waited forever. It now times out after 10 minutes, so an export that hangs ends at that point, and one that needs longer will not finish.